**Should I skip an artifact whose `id` I've already downloaded?**

*My Compliance API job caches by artifact `id` to avoid repeat downloads. Seemed like an easy win.*

That cache drops revisions. An artifact, meaning a versioned document in a message's `artifacts` array, can be revised over several assistant turns in one Claude Enterprise chat. Each revision keeps the same `id` and receives a new `version_id`. Artifact content is also downloaded by `version_id`, not by `id`, so the version is the right cache key.

This Python snippet collects the versions from a parsed Get chat messages response named `chat`:

```python
versions = {
    artifact["version_id"]
    for message in chat["chat_messages"]
    for artifact in message.get("artifacts") or []
}
```

Keep the `id` next to each version to group the revisions of one document.